**I'm writing a parser for the telemetry destinations list. Is the response a bare array, or is it wrapped in something?**

It's wrapped in an object with two top-level fields. When you call the Claude API's beta endpoint `GET /v1/organizations/telemetry_destinations`, the response contains:

- `data`, an array of BetaTelemetryDestination objects. These are the destinations on the current page, newest first.
- `next_page`, either a string or null. A string is the cursor for the next page, which you send back as the `page` query parameter. Null means you're on the last page.

Your parser should therefore read destinations from `data` and declare `next_page` as nullable. Keep in mind that `data` holds a single page, 20 destinations by default, so it may be only part of the organization's list.